`mcp.allowed_hostnames` and `mcp.private_hostnames`, the two Model Context Protocol (MCP) host lists in the self-hosted Claude Managed Agents settings file, treat ports differently. An allowed entry may include one, and it should when the host runs other services. A private entry is written without one.

```yaml
mcp:
  allowed_hostnames:
    - mcp.internal.example.com:443
  private_hostnames:
    - mcp.internal.example.com
```

With no port on the allowed entry, every port on that host is open to anyone who can save an agent. List a name as private only when you control its DNS records.